**Q: For an MCP server smoke test, isn't it enough to confirm that valid calls succeed?**

Not according to the Node/TypeScript SDK v2 guide in Anthropic's mcp-builder skill. It asks a self-check to do two things: call read-only tools using realistic arguments, and confirm that one invalid input gets rejected. Bad arguments must be returned as a tool error that the model can read, and the test verifies this by asserting that `isError` equals `true`. The guide's example sends a search query that is a single character long:

```typescript
const invalid = await client.callTool({ name: "example_search_users", arguments: { query: "j" } });
assert.equal(invalid.isError, true, "a one-character query should be rejected");
```